To keep a Claude project to yourself while the rest of your Team or Enterprise organization stays out, you want the visibility under which nobody but you has access at the start. Other members can't reach the chats, the project knowledge or the artifacts without an explicit invitation. Claude calls this a private project, and the option that produces it is labeled "Only people invited". It is a choice for classic projects.